The `stopDetails` property of a message in the official Anthropic PHP SDK is tied to one particular stop reason. When a Claude API response comes back with `stopReason` set to `'refusal'`, the message includes `stopDetails` as structured data. Two properties describe what happened: `category` classifies the refusal and `explanation` gives the accompanying explanation.

```php
if ($message->stopReason === 'refusal' && $message->stopDetails !== null) {
    $category = $message->stopDetails->category;
    $explanation = $message->stopDetails->explanation;
}
```